The Claude Tag API changes Claude's settings in Slack. Despite the word "tag" in its name, those Slack settings have no relationship to project tags, the Claude Enterprise beta labels (such as `cost_code` set to `CC-4410`) placed on claude.ai projects so that reports can group usage and cost. Use the Claude Tag API for Slack settings and the project tag endpoints of the Admin API for labeling projects.